**Pointing at something without pressing it**

Lena tests a sales dashboard whose charts reveal their figures when the pointer rests over a bar. She wants her Claude-based test setup to bring up those figures without selecting anything.

The fitting tool is `mouse_move`, from the `computer` toolset in the Claude Messages API. Its input type is `ComputerMouseMoveInput`, and it moves the cursor to a specified (x, y) pixel coordinate. An input for hovering over one bar could look like this:

```json
{"coordinate": [420, 310]}
```

The tool's description sets a limit on its use: "Use this ONLY to hover without clicking; otherwise use a click action directly." Lena's chart check is the intended case, since nothing gets clicked. For the dashboard's export button, a click tool such as `left_click` is the right choice, because it can click at a specified coordinate with no separate move first.